**If I put `role: 1` in a Zoom Meeting SDK signature, anyone using it becomes the host, right?**

Not on that value alone. In the JWT (JSON Web Token) signature that the Zoom Meeting SDK uses to authenticate people joining a meeting, `role` 1 does mean Host, that is, join as host. However, the Meeting SDK authorization reference in the Zoom plugin from Anthropic's knowledge-work-plugins repository attaches a condition: joining as host requires the host key or being the meeting owner. The other value, `role` 0, means Participant, and a user with that role joins as an attendee. So use 0 for attendees, and use 1 when the user has the host key or owns the meeting.